Lucía edits the newsletter of an animal shelter. This month's lead story opens warmly, then turns stiff halfway through, where a second volunteer took over. She senses the break but cannot point to the sentences that cause it.

The Voice and Tone check in the `brand-review` skill, part of Anthropic's Marketing plugin, addresses this when brand guidelines are configured. It poses three questions: whether the content matches the defined brand voice attributes, whether the tone is appropriate for the content type and audience, and whether any shifts in voice feel inconsistent. The skill also tells Claude to flag the specific sentences or phrases that deviate and to explain why each one does. For Lucía, that means a review naming the stiff lines, with reasons she can pass on to the volunteer.